"What actually happens between signing in and seeing past calls on a customer's page?" a product manager asks while writing tickets for a calling feature. She wants the steps in order so that she can split the work between front-end and back-end engineers.

The Zoom plugin for Claude, a partner-built plugin, has a phone skill reference that extracts a five-step lifecycle from Zoom's CRM-Sample app:

1. The user authenticates with Zoom OAuth.
2. The server stores the access/refresh token session state.
3. The UI renders the Smart Embed iframe.
4. The UI sends a click-to-call command and listens for events.
5. The backend fetches call history and contact data for CRM views.

The sequence shows where each responsibility sits. Steps 3 and 4 are UI work, while token storage in step 2 and the data fetching in step 5 belong on the server side.